**I assumed any custom tool call that isn't denied is okay to run in Claude Managed Agents. Is `state !== "deny"` a good enough check?**

No. Anthropic's TypeScript reference custom tool loop demands an explicit `allow`, and it executes only `agent.custom_tool_use` calls. For `agent.tool_use` and `agent.mcp_tool_use`, the client does nothing except answer an `ask`.

```typescript
function nextStep(call: ToolCall) {
  const state = states.get(call.id) ?? call.evaluated_permission;
  if (state === "ask") return confirm;
  if (call.type !== "agent.custom_tool_use" || state === "deny" || state === "closed") return;
  if (state === "allow") return run;
  return () => Promise.reject(new Error(`Not running ${call.id}: its permission is ${state}`));
}
```

`confirm` asks the user, `run` executes the tool, and `states` stores confirmation results or `"closed"`. Your check would execute unapproved `ask` calls and unrecognized values. Here, a custom call with any other permission is rejected, and the process exits with code 1.